Denying `Create*`, `Update*`, and `Delete*` in an IAM policy for Claude Platform on AWS does not close every write route under `/v1/organizations/external_keys`, where customer-managed encryption key registrations are managed. `POST /v1/organizations/external_keys` and `DELETE /v1/organizations/external_keys/{id}` escape those patterns, since the actions behind them start with other verbs. To stop all writes there, deny three `aws-external-anthropic` actions by name: `RegisterKey`, `UpdateKey`, and `DisableKey`.